**Q: With most streaming APIs I've used, a clean close means "done". Can I treat the end of the iterator that way for a Claude Managed Agents session?**

No. The server can end a quiet stream with no error, so a clean close proves nothing about the turn. Only two events do: `session.status_terminated`, or `session.status_idle` with a `stop_reason.type` other than `requires_action`.

Track whether your loop left through one of those two breaks. If the stream threw, or ended before either event arrived, run the reconnect routine again: open the stream with `client.beta.sessions.events.stream(session.id)`, read the history with `client.beta.sessions.events.list(session.id)`, then tail the live stream while deduping on event ID.